Chen's review screen shows how much a requester has spent next to their request for a higher cap. His typed parser declares the money fields as numbers and throws an error on a pending request.

In the example response of the Claude API's List Spend Limit Increase Requests endpoint, `GET /v1/organizations/spend_limit_increase_requests`, those figures are strings. They sit in `spend_summary`, which pending requests include live for the requester. The object contains `actor`, `amount`, `auto_raise`, `currency`, `period`, `period_to_date_spend`, `scope`, `source` and `spend_limit_id`. An excerpt with the nested objects removed looks like this:

```json
{
  "amount": "50000",
  "currency": "USD",
  "period": "daily",
  "period_to_date_spend": "12050.5",
  "spend_limit_id": "spend_limit_id"
}
```

Chen declares `amount` and `period_to_date_spend` as strings and converts them himself before doing arithmetic, allowing for a fractional part as in `"12050.5"`. `"USD"` is the example's value for `currency`.